# Code review: request settings for Claude Opus 5.6

A pull request moves a service to Claude Opus 5.6 on the Claude API and keeps these JSON settings:

```json
{
  "model": "claude-opus-5-6",
  "temperature": 0.2,
  "speed": "fast",
  "tools": [{"type": "computer_20251124"}]
}
```

One field of its structured-output schema, which describes the shape the answer must take, reads:

```json
{"type": "string", "nullable": true}
```

**`temperature`: delete it.** The sampling parameters `temperature`, `top_p` and `top_k` are removed on Claude Opus 5.6, and any one of them causes a 400. The rule also covers Claude Opus 5.5 and 5, Fable 5/5.1/5.2, Opus 4.8 and 4.7, and Claude Sonnet 5.6, although Claude Sonnet 5.6 can accept a default value before API version `2026-10-21`.

**`speed: "fast"`: verify it or drop it.** Claude Opus 5.6 and Claude Sonnet 5.6 return 400 for this setting unless the Fast Mode page lists it for the platform in use.

**`computer_20251124`: replace it.** This computer tool type is refused by Claude Opus 5.6 and Claude Sonnet 5.6, on Amazon Bedrock too, and by Claude Opus 5.5 on the Claude API. The entry to declare needs no beta header, `name` or display size:

```json
{"type": "computer_toolset_20260801"}
```

**`nullable`: remove it.** The keyword is not part of JSON Schema. On Claude Opus 5.6 and Claude Sonnet 5.6, such a keyword in a structured-output or strict-tool schema makes the request fail with 400.

**Response handling: add a case.** A 200 status does not prove that the answer fits the schema. On these two models, output that never matches arrives as a 200 with `stop_reason: "schema_enforcement_failed"`. On Amazon Bedrock the same failure is a 400.